# Timeline: How Spotify's Code Automation Reached the Claude Agent SDK

This sequence follows Anthropic's customer case study of Spotify.

**The foundation: Backstage.** Spotify's code spans thousands of repositories that need continual language modernization, framework upgrades, dependency updates and configuration changes. Backstage, the internal developer portal (IDP) that Spotify built for itself, standardizes how components are built and makes ownership clear. The case study gives the reasoning in one line: "You can't safely automate what you don't understand."

**2022: Fleet Management.** On that base, Spotify introduced Fleet Management, a framework that applies a code change to dozens, hundreds or thousands of repositories at once.

**July 2025: the background coding agent.** Spotify integrated the Claude Agent SDK into its Fleet Management infrastructure. The resulting agent works autonomously, starting from a natural language prompt and ending at a merged pull request.

**At the time of the case study.** Around half of Spotify's pull requests were driven through Fleet Management. Niklas Gustavsson, Spotify's Chief Architect and VP of Engineering, said Claude had become the company's model of choice over the past six months because it had consistently delivered the strongest performance for large-scale code transformation work. He added: "As we raise the bar again, we've adopted Sonnet 4.5 as our new default, because it currently leads on the metrics that matter for fleet-wide engineering at scale."

**Planned next.** Spotify expected that integrating Claude Code more deeply into its Continuous Integration infrastructure would raise both success rates and code quality. It also planned to bring the agent to its macOS and iOS codebases, aiming to accelerate client engineering velocity. The team described the opportunity ahead as less a matter of raw tooling than of helping engineers learn to craft effective prompts.